Moments after switching on **Offline access** in the Claude Console, the developer of a language-tutoring app sends a customer to approve billing. The pushed authorization request for `billing:attribution offline_access` comes back with `invalid_scope`, although the setting is clearly saved.

The app uses Linked billing, a Claude API beta through which customers pay for Claude usage from their own Claude organization. Here are two reasons that `auth.claude.com` refuses a pushed authorization request with `invalid_scope`:

- The request asks for a scope that the OAuth app doesn't have.
- The request is sent in the few minutes after the app's scopes change, before the change reaches `auth.claude.com`.

The developer should first confirm on the **Permissions** tab that every requested scope is turned on. Since both are on in this case, the cause is timing: wait a few minutes and send the request again.